**Q: I went looking for a `clientSecret` setter while filling in refresh settings for a new Managed Agents vault credential in Java. What's the method actually called, and what else goes on that builder?**

The secret is passed with `clientSecretPostTokenEndpointAuth(...)`. It belongs on `BetaManagedAgentsMcpOAuthRefreshParams.builder()`, which builds the refresh settings when you create an MCP OAuth credential in a Claude Managed Agents vault, the beta-namespace store for MCP server credentials. The same builder takes `tokenEndpoint`, `clientId`, `scope` and `refreshToken`:

```java
var refresh = BetaManagedAgentsMcpOAuthRefreshParams.builder()
    .tokenEndpoint("https://slack.com/api/oauth.v2.access")
    .clientId("1234567890.0987654321")
    .scope("channels:read chat:write")
    .refreshToken("xoxe-1-...")
    .clientSecretPostTokenEndpointAuth("abc123...")
    .build();
```

In this Slack example, both scopes share one string. Pass the result to `.refresh(...)` on `BetaManagedAgentsMcpOAuthCreateParams`.